**`awsCredentialExport` startup hang on Bedrock**

`awsCredentialExport` helpers were tied to a Bedrock bug that Claude Code 2.1.206 fixed on July 9, 2026. When such a helper was in use on a network with restricted egress, meaning limited outbound traffic, Claude Code could hang at startup for multiple minutes. The fix was specific to Bedrock under those conditions.